**Q: I figured the managed settings in our Claude apps gateway YAML only travel to developers' machines, so nothing I write in `claudeMd` could ever reach Anthropic. Correct?**

Only partly. Managed settings do flow from your Claude apps gateway YAML to the Claude Code CLI. After that, however, Claude Code sends some settings to the model, so those settings can reach Anthropic whenever your prompts do. Examples are permission rules, auto mode settings, and instructions in the `claudeMd` key. Whether your prompts reach Anthropic depends on the upstreams (model providers) configured in the gateway. Anthropic processes requests sent to the Claude API, Claude Platform on AWS, Claude Models on Google Cloud (Anthropic managed), and Microsoft Foundry.